# Invezgo: Indonesian Market Data in Claude

Invezgo is a plugin in the Claude marketplace that links Claude to data from the Indonesia Stock Exchange. The exchange is abbreviated IDX in English and is known in Indonesian as Bursa Efek Indonesia, or BEI. Alongside exchange data, the plugin gives Claude access to the user's own Invezgo portfolio and watchlist.

According to its marketplace listing, a user can put questions in plain English or in Bahasa Indonesia, and the answers are backed by real market data. The listing says coverage extends to every listed stock (*saham* in Indonesian) and every index, and it names IHSG/JCI and LQ45 among the indices.

Part of the data describes individual prices and trading. Invezgo supplies price charts in both real-time and historical form, together with intraday data, the order book, the order queue and running trade.

Another part describes movement across the market. The connector reports foreign flow, which the listing glosses as net buy/sell *asing* (foreign). It also covers top gainers and losers, top accumulation, momentum and sector rotation.

Three further features help with finding and studying stocks: a stock screener, price seasonality and technical indicator charts. A question can therefore start wide, with the screener or the top gainers, and then narrow to one stock's historical chart, its intraday data or its order book. All of these draw on the same connector and concern the same exchange, the IDX.